**Our IDE extension pushes settings into Claude Code, but IT also deploys a policy. Which knob decides whether ours count?**

That knob is `parentSettingsBehavior`. An embedding host process, such as the Agent SDK or an IDE extension, can supply managed settings to the Claude Code sessions it launches. When an admin-deployed managed tier exists as well, this key chooses whether Claude Code applies the host's settings. It accepts the strings `"first-wins"` and `"merge"`.

The key has Managed scope, so it belongs in what your organization deploys and not in user, project, or local settings files. If IT delivers policy through several admin sources, Claude Code reads `parentSettingsBehavior` from the one it selects by rank, so ask them to set it there.